**Webinar live stream operations in the Zoom Meetings API**

`getWebinarLiveStreamDetails`, `webinarLiveStreamUpdate` and `webinarLiveStreamStatusUpdate` handle a webinar's live stream in the Zoom Meetings API. The first reads the stream's details, the second updates the stream, and the third changes its status. Both update operations use PATCH, on different paths. They are inventoried by the Zoom plugin in Anthropic's knowledge-work-plugins GitHub repository.

```
GET   /webinars/{webinarId}/livestream         getWebinarLiveStreamDetails
PATCH /webinars/{webinarId}/livestream         webinarLiveStreamUpdate
PATCH /webinars/{webinarId}/livestream/status  webinarLiveStreamStatusUpdate
```